**Design note for administrators: controls over synced and enterprise skills in Claude Code**

Claude Code downloads synced skills from a user's claude.ai account, so it applies rules to them that don't apply to locally stored skills.

**Tool permissions.** A synced skill's `allowed-tools` frontmatter field takes effect in terminal, VS Code, and Agent SDK sessions on the user's machine. An organization that turns on `allowManagedPermissionRulesOnly` changes that, and the field no longer applies.

**Shell execution.** A synced skill's `!` commands, the shell commands embedded in its body, can run in terminal and VS Code sessions under the usual permission checks. The `disableSkillShellExecution` setting stops them. Review its wider reach before turning it on, because `!` commands in users' own skills and in plugins stop as well.

**Display text.** From v2.1.228 onward, Claude Code sanitizes display text supplied by a synced skill, such as the description. Control characters are stripped. Text that reaches Claude also has its angle brackets escaped, which keeps it from imitating Claude Code's internal formatting.

**Naming.** Skills, custom commands, and saved workflows outside a plugin must avoid the name `anthropic-skills` and the prefix `anthropic-skills:`. Those names are reserved for synced skills, and an item that uses one doesn't load. A startup notice reports the first item to rename or edit.

**Retiring an enterprise skill.** Enterprise skills live in `.claude/skills/` inside the managed settings directory, and removing one is an administrator's job. Delete the skill's directory there, for example `/etc/claude-code/.claude/skills/<skill-name>/` on a Linux machine.